**How should an MCP tunnel authenticate to a forward proxy that demands a username and password?**

Preferably it shouldn't have to. For a Claude Enterprise MCP tunnel, the better route is a rule on the forward proxy that lets the tunnel stack through without credentials, so raise that with whoever runs the proxy.

If you deploy with Helm, don't embed credentials in the `HTTPS_PROXY` address. Both the pod spec and the Helm history store that address, so anything written into it is stored with it. Keep the value to a plain address such as `http://proxy.example.corp:3128`.